The Netlify Skills plugin for Claude Code puts its emphasis on current Netlify conventions. Its marketplace listing names three of them. The first is v2 functions. The second is reading environment variables with this call:

```js
Netlify.env.get()
```

The third is the use of framework-aware adapters, which the listing names for four frameworks: Vite, Astro, Next.js and TanStack.